**Seeing what changed during a desktop cleanup**

A person who hands off a desktop cleanup can follow along through progress updates and then read a summary of the changes. Removals, such as empty junk files and empty folders, are reported under the heading "Cleaned up." The summary also shows the new folders, which might be Screenshots, Photos, Videos, Documents and Projects. This reporting comes from Claude when it runs a desktop-organizing task through Claude Desktop, where it scans the desktop, categorizes every file and creates the folder structure.